Every time a pet-sitting marketplace renames a field in its Go code, someone forgets to update the hand-typed JSON that tells Claude what the sitter search accepts, and calls start failing to line up.

The Anthropic Go SDK's beta tool runner removes the second copy. It generates a tool's schema, the description of its inputs, automatically from `jsonschema` tags on a Go struct:

```go
type FindSitterInput struct {
    City string `json:"city" jsonschema:"required,description=The city name"`
}

sitterTool, err := toolrunner.NewBetaToolFromJSONSchema(
    "find_sitter",
    "Find a pet sitter in a city",
    func(ctx context.Context, input FindSitterInput) (anthropic.BetaToolResultBlockParamContentUnion, error) {
        return anthropic.BetaToolResultBlockParamContentUnion{
            OfText: &anthropic.BetaTextBlockParam{Text: "Sitters near " + input.City},
        }, nil
    },
)
```

The tag marks `city` as required and gives it a description, and the handler receives the same struct as its typed input. `toolrunner` is imported from `github.com/anthropics/anthropic-sdk-go/v2/toolrunner`. The manual loop works differently: `ToolParam.InputSchema` uses a map and no struct tags.